A system prompt that tells the executor model to "pass your question as an argument to the advisor" asks for something the Claude Messages API's beta advisor tool doesn't support. The executor signals only the timing of a consultation. Context for the advisor model is built by the server from the transcript, which includes the system prompt, tool definitions, earlier turns, tool results and the executor's text so far in the turn. No other channel exists in the call itself, since `server_tool_use.input` is always the empty object `{}`.